**Q: Our engineers want the list of deploys that might have caused the outage, but that doesn't belong in what we send customers. Do I have to run Claude Cowork twice?**

No, a single run can produce both the internal and the external material. Add this line to your incident review prompt in Claude Cowork:

```
write an internal appendix with the suspect deploys; keep the customer doc to impact and remediation
```

With that instruction, the suspect deploys go into an appendix for your internal readers, while the customer-facing document is limited to what the impact was and how it is being remediated.